A sandboxed Python environment, secure execution, session persistence and MCP dispatching are the four pieces of infrastructure that one team in the Built with Opus 4.7 hackathon said it did not have to build, because Anthropic already hosts them. The team's week went into the product surrounding those pieces. The service that spared the work was Claude Managed Agents, and the claim comes from Adam Hnaien, co-builder with Idriss Benguezzou of the factory-maintenance project ARIA (Adaptive Runtime Intelligence).